`POST /credentials`, the Claude Tag API request that adds a credential to a Bundle, is all-or-nothing. When the API refuses any one field, it stores nothing. A request with valid `allowed_hosts` and `auth` but a blank `display_name`, for example, creates no credential. The Claude Tag API is in beta and available to Claude Enterprise organizations only.